**Q: We expect many customers to apply to Anthropic for ZDR through us. What's one-time setup and what repeats?**

Claude Platform's process for end customers who apply for zero data retention (ZDR) has six steps. The first two happen once: you separate your traffic into a ZDR workspace and a 30-day retention workspace, and you accept the Platform Zero Data Retention terms. The other four repeat for every end customer. In step 3 you create a user profile for the customer, in step 4 you send the enrollment link, in step 5 you check whether Anthropic approved the customer, and in step 6 you move that customer's traffic to the ZDR workspace.